A staff engineer is drafting a proposal to speed up maintenance across his company's many repositories. His readers trust hands-on engineers more than executives, so he looks for a practitioner's account of what an agent changed.

Anthropic's case study on Spotify quotes Max Charas, Senior Staff Engineer at Spotify, on the background coding agent that Spotify built with the Claude Agent SDK. "Our engineers are now able to execute fleet-wide migrations at a pace that simply wasn't possible before," Charas said. Fleet-wide migrations are code changes applied across many repositories at once, which Spotify runs through its Fleet Management framework.

Charas called the result "a promising sign of how AI can reduce the complexity of maintaining large code bases and a clear signal of how AI is reshaping development velocity." The proposal attributes both statements to him by name and title.